**README: `add_external_key.py`**

This internal script adds a customer-managed encryption key (CMEK) to our Claude Platform organization by calling `client.organization.external_keys.create()` from the Python SDK for the Admin API.

**Who should not run it**

The Admin API procedure covers Claude Platform. If your account is on Claude Enterprise, Claude Platform on AWS, or Claude Models on Google Cloud (Anthropic managed), follow the CMEK setup page for your product instead.

**What it does not do**

It does not generate a key. Create the key first in AWS KMS, Google Cloud KMS or Azure Key Vault, the three services Claude Platform accepts, and keep the values that the setup steps tell you to copy.

**Environment**

```bash
export ANTHROPIC_AUTH_TOKEN="<org-admin-access-token>"
unset ANTHROPIC_API_KEY
```

The token needs the `org:admin` scope. Do not skip the second line: when a shell has both variables set, the API key is the credential that gets sent, whether you use the SDK or the `ant` CLI.

**Inputs**

The script forwards your values as `provider_config`, the dictionary that identifies the key.

| Key service | `type` | Other fields |
|---|---|---|
| AWS KMS | `"aws"` | `kms_arn` |
| Google Cloud KMS | `"gcp"` | `key_name` (full resource name starting with `projects/`) |
| Azure Key Vault | `"azure"` | `vault_uri`, `key_name` (key name only), `tenant_id` |

Azure users should write the vault URI in the form `https://<your-vault-name>.vault.azure.net/` and supply the vault's own tenant ID as `tenant_id`.

**Output**

The script prints `external_key.id`, the external key ID used for validation and for attaching the key to a workspace.